**`docx` and the other pre-built Agent Skills**

`docx` is the skill ID of one of Anthropic's pre-built Agent Skills; `pptx`, `xlsx` and `pdf` are others. Each skill bundles instructions and files for one kind of task, and Claude loads the bundle when the task calls for it. On the Claude Messages API, a developer enables one by listing its ID in the `container` parameter and adding the code execution tool, as in these Python arguments:

```python
container={"skills": [{"type": "anthropic", "skill_id": "docx", "version": "latest"}]},
tools=[{"type": "code_execution_20260521", "name": "code_execution"}],
```